Imagine a company whose SPIFFE identities come from a commercial issuer and which wants Claude API access through Workload Identity Federation. It consults the vendor's documentation to expose an OIDC discovery endpoint and to fetch JWT-SVIDs, the signed tokens its workloads present. It confirms that `iss` and `iat` are populated, since Anthropic requires both. From there it configures Anthropic, acquires and uses the token, and scopes its federation rule as any SPIFFE user would. The only steps it skips are the SPIRE configuration steps.